**Q: My Zoom Video SDK config object is built in Dart. What line actually joins the session?**

The Flutter Video SDK example in the Zoom plugin for Claude (`partner-built/zoom-plugin` in anthropics/knowledge-work-plugins) joins by awaiting `zoom.joinSession` and passing it the config. There, `joinConfig` is a `JoinSessionConfig` object holding the session name, the backend-signed Video SDK JWT, the user name and the audio and video options:

```dart
final joinConfig = JoinSessionConfig(
  sessionName: 'my-session',
  token: '<VIDEO_SDK_JWT>',
  userName: 'Mobile User',
  audioOptions: {'connect': true, 'mute': true},
  videoOptions: {'localVideoOn': true},
);
await zoom.joinSession(joinConfig);
```

This call is the third step in the example's four-step flow. In the step that follows, the UI reacts to session and user event callbacks.